While testing a chess coaching site, a developer notices that the panel showing Claude's reasoning sits still for a while, jumps forward by a whole paragraph, and stalls again. He suspects his web server is buffering the output and starts looking for a misconfiguration.

This uneven rhythm is normal when streaming thinking summaries from the Claude API. Thinking is the reasoning Claude does before answering, and `thinking={"type": "adaptive", "display": "summarized"}` streams a summary of it in `thinking_delta` events. That content comes in bursts: it can arrive in large chunks, with pauses between them.

His code should therefore append each `delta.thinking` value whatever its length, and the interface should allow for gaps. With the Python SDK, `print(delta.thinking, end="", flush=True)` shows each chunk once it is received, although the pauses between chunks remain. On Claude Opus 5.6 and Claude Sonnet 5.6, the summary arrives only after the reasoning ends.